Ravi, a construction estimator, is on a job site with only his phone. He has a free usage refill on his Claude account and needs it now to finish a bid, but he's tapped through the chat screen twice without finding where to claim it.

The refill is a limit reset, which Claude gives occasionally to eligible plans, and it's claimed from settings. The steps are the same in Claude Mobile, Claude Desktop, and Claude on the web:

1. Open Settings > Usage (claude.ai/settings/usage).
2. Find the **Limit resets** section and choose "Reset for free."
3. Confirm by choosing "Reset for free" once more.

The usage covered by his reset's type, five-hour, weekly, or Fable, is then restored. Ravi should be sure before the confirmation step, because a used reset can't be reversed.